Oren is drafting a tooling plan for forty engineers. His notes list three Claude agents that touch GitHub pull requests, and he has to explain to his director whether they're related and which one actually pushes fixes when a build breaks.

They belong together. PR Steward is one of the Claude Ship agents, alongside Code Review and Claude Approvals. PR Steward is the one that pushes commits to address review feedback and attempts to fix failing checks and merge conflicts. It's in public beta on Team and Enterprise plans.

The three interact. PR Steward works on the findings that Code Review marks **Important**. When the Claude Approvals check waits for something a commit can fix, PR Steward works on it, and it leaves the check when it waits for people's approvals. Before turning PR Steward on, Oren should compare it with auto-fix and `/steward`, confirm his organization qualifies, and review billing.